**Building an internal dashboard of connector requests for our Claude Enterprise org. Which scope does a read-only key need, and where do the decisions on requests show up?**

Use a Compliance Access Key with the `read:compliance_org_data` scope. Starting December 9, 2026, such a key could read your organization's connectors and connector requests through the Connectors API, which is part of the Admin API. The Connectors API was in beta for Claude Enterprise organizations at that release.

For the decisions, look at the Compliance API's Activity Feed. It records the approvals, denials, and blocks that Enterprise Admin API keys make. Your dashboard can pull connectors and requests from the Connectors API and pull those key-made decisions from the Activity Feed.